The API keys page of admin.claude.com (https://admin.claude.com/api-keys), under **Identity and access**, is where keys under Centralized Management are created and deleted. These keys work across all organizations under an enrolled parent organization that includes a Claude Enterprise organization. The required role follows the key's scopes: Compliance API scopes call for a parent organization owner, and a key with group scopes only can be handled by a parent organization owner or admin.